# Incident review: two 400 errors in a support agent on Claude Opus 5

**Background.** The support agent calls the Claude API with Claude Opus 5, `high` effort (`output_config.effort`) and thinking turned off. One release changed two things, and each produced its own 400 `invalid_request_error`.

**First failure.** A refactor merged the thinking settings into one helper, which began to emit this object:

```json
{"type": "disabled", "budget_tokens": 4000}
```

Every request was rejected with a message of this form, where `{type}` is the thinking type and `{field}` is the unwanted field:

```text
thinking.{type}.{field}: Extra inputs are not permitted
```

The API returns this when `display`, `budget_tokens`, or `block_binding` travels with type `"disabled"` or `"between_tools"` (the value that Claude Sonnet 5.5 takes in place of `"disabled"`). Both types must stand alone. The helper was corrected to emit:

```json
{"type": "disabled"}
```

**Second failure.** With that fixed, longer conversations still failed. The release had added a per-message effort change, which sets a new effort level partway through a conversation, to drop to `low` for closing replies. The logs showed this template filled in:

```text
messages.{i}: output_config.effort '{level}' differs from the '{current}' in effect before it; effort cannot change when thinking is disabled on this model. Use effort '{current}', or enable thinking.
```

The `messages.{i}` prefix identified the message that carried the change, `{level}` was `low` and `{current}` was `high`. A per-message change to another level is refused while thinking is off.

**Resolution.** Two fixes were open: delete the per-message change, or use adaptive thinking by omitting `thinking` or sending `{"type": "adaptive"}`. The team wanted thinking to stay off, so it deleted the change and kept `high` throughout.